About 4 MB travels with every screenshot at 1280×800 when the full screen is sent without compression. On localhost that is acceptable, and anywhere else it is slow. The cause is Raw encoding, the sole encoding that Anthropic's sample VNC driver supports. Its connection options are narrow too: password-protected servers and those older than RFB 3.7 (RFB being the protocol behind VNC) are left out, and the server must offer the `None` security type. These limits apply to the example driver in the Computer Toolset Quickstart.